Adding embeddable Zoom meeting components to a project through NPM takes one command and one import, as the partner-built Zoom plugin for Claude shows in its skill for Zoom Meeting SDK Web Component View. The command is `npm install @zoom/meetingsdk --save`. The import path then ends in `/embedded`, and its default export is brought in under the name `ZoomMtgEmbedded`:

```javascript
import ZoomMtgEmbedded from '@zoom/meetingsdk/embedded';
```